Pinning every tool to one version for years is house policy at a company that makes sheet-music software. Its build engineer plans to freeze the program that checks the organization's Access Transparency events too, expecting it to download new signing keys whenever they change.

That expectation is wrong for `axt-verify`, Anthropic's open-source verifier for the Access Transparency transparency log (beta). Each release has one or more log signing keys built in, taken from Anthropic's published key fingerprints. Because the keys ship inside the binary, `axt-verify` never asks the API which key to trust.

A key rotation is therefore handled by changing the release. When Anthropic rotates a key, the engineer upgrades on the switch date to the release that carries the new key, using the usual install command (Go 1.27 or newer):

```bash
go install github.com/anthropics/axt-verify/cmd/axt-verify@latest
```